**Q: I pasted an API token into a Claude for Manufacturing chat. I assumed it would quote the token back when telling me which one to revoke. Isn't that the helpful thing to do?**

The plugin's `secret-config.md` forbids exactly that. Its skills are told never to reproduce a credential, token or secret the user typed, in any form: not quoted, not in code formatting, not in a warning and not in a rotation instruction. They call it "the token you pasted." The file explains that a sentence like *"revoke `<the secret>` in the admin settings"* repeats the secret, as does one promising not to repeat the token while containing it. Telling you to rotate is right; in the file's words, "the string inside it is the leak."